**Q: I turned off `reqwest` in the Anthropic Rust crate to use my own transport, and now the methods that upload from a file are gone. What did I lose?**

You lost `rt-tokio`, a Cargo feature that `reqwest` enables for you. In the `anthropic` crate (public beta), `rt-tokio` provides two things: timeouts and retry delays that run on tokio's timer, and the methods that upload from a file or download to one. A default install has it because `rustls` enables `reqwest`, which in turn enables `rt-tokio`. Once `reqwest` is out of the build, nothing in that chain turns it on, so list `rt-tokio` among your features yourself to get the file methods and the tokio-based timing back.